**Q: Pneumonitis example in the clinical-trial-protocol skill: when does dosing resume?**

Only after two conditions are both met. Anthropic's clinical-trial-protocol skill (anthropics/healthcare repository) uses Grade 2 pneumonitis as the example row for its intervention-specific dose modification table. The action is to hold the intervention, and management is prednisone 1 mg/kg/day, tapered over 4-6 weeks. The restart cell reads "Resume at reduced level after resolution to Grade ≤1 AND steroid taper complete", so the participant returns at a lower dose level rather than the original one. Grade 3-4 pneumonitis, or a recurrence of Grade 2, leads to discontinuation. The row illustrates the table format for a preliminary protocol and is not medical advice.